**`updated_at` filters on List Academy Enrollments**

`updated_at[gt]`, `updated_at[gte]`, `updated_at[lt]` and `updated_at[lte]` filter the Claude API's List Academy Enrollments results by update time. Each takes an RFC 3339 timestamp, and they can be combined. Set `order_by=updated_at` alongside them. The `[gte]` and `[gt]` filters also return Claude Academy enrollments updated slightly before the given timestamp. The endpoint requires a Claude Enterprise organization without HIPAA readiness enabled and an Admin API key with `read:academy`.

```bash
curl -g "https://api.anthropic.com/v1/organizations/academy/enrollments?order_by=updated_at&updated_at[gte]=2026-12-01T00:00:00Z&updated_at[lt]=2026-12-08T00:00:00Z" \
    -H 'anthropic-version: 2026-10-21' \
    -H "Authorization: Bearer $ANTHROPIC_API_KEY"
```